The `seedance-2.0-i2v` card in the QuickDesign skill lists two QuickDesign CLI commands for looking up Seedance 2.0 Image-to-Video:

```bash
quickdesign cost seedance-2.0-i2v -d 12 -r 1080p
quickdesign video models | jq '.data[] | select(.slug=="seedance-2.0-i2v")'
```

The first reports the model's cost. The second lists the video model registry and uses `jq` to keep only the entry whose slug is `seedance-2.0-i2v`.